**One-at-a-time prompt fixes for Claude Fable 5.2**

One-at-a-time tuning is the last step of a migration to Claude Fable 5.2. For every behavior observed while running your longest agentic tasks, such as stopping early or over-delegating, add the matching prompt text or follow the matching advice, then evaluate before moving to the next. Two things get measured for each change, both on your own tasks: its effect and its token cost.